Omar, a technical writer building search for his product's manuals, has so far sent Claude only "summarize this" plus a fragment of text. He wonders what background a better request should carry.

The chunk-summarization prompt in the Claude Cookbook guide on retrieval augmented generation (RAG), published July 2, 2024, is a good template. Written as a Python f-string and sent to `claude-haiku-5-5`, it supplies a short description of the whole knowledge base, then the heading and text of the chunk (one document piece):

```
Context about the knowledge base:
{knowledge_base_context}
Content to summarize:
Heading: {doc["chunk_heading"]}
{doc["text"]}
Please provide a brief summary of the above content in 2-3 sentences. The summary should capture the key points and be concise. We will be using it as a key part of our search pipeline when answering user queries about this content.
```

The final sentence tells Claude what the summary is for. Omar replaces the description with one about his manuals.